Availability through the Messages API alone, for every model, describes how Claude's thinking is offered on four platforms. Thinking here means the reasoning Claude does ahead of its answer, and Managed Agents does not appear among the APIs listed for it on this group. The four are Claude Models on Google Cloud (Google managed), Amazon Bedrock, Amazon Bedrock (bedrock-runtime), and Microsoft Foundry. The Google managed offering should not be confused with the Anthropic managed one, which lists both APIs.